**Base URL and canonical OpenAPI JSON in the Zoom plugin's Team Chat reference**

The Team Chat reference of the Zoom plugin (`references/team-chat.md` in the rest-api skill, GitHub repository anthropics/knowledge-work-plugins) records two addresses for the Zoom Team Chat API. One is the base URL, and the other is the canonical OpenAPI JSON document on the Zoom API Hub:

```
Base URL:     https://api.zoom.us/v2
OpenAPI JSON: https://developers.zoom.us/api-hub/team-chat/methods/endpoints.json
```

The HTTP methods and paths that the file lists are generated from the `paths` object of the official Zoom API Hub.